A hobbyist building a desk assistant in Python planned to sort questions by keyword, sending clock questions down one path and arithmetic down another. With Claude on Amazon Bedrock, she doesn't need that sorting.

Her `run_conversation` function is a loop that offers Claude a datetime tool, runs tools whenever the stop reason is `"tool_use"`, and exits on any other value. The stop reason is the value that tells why Claude stopped generating. Two tests, using her own `add_user_message` helper, go through the same code:

```python
# Tool-requiring question
messages = []
add_user_message(messages, "What time is it?")
run_conversation(messages)

# Simple question
messages = []
add_user_message(messages, "What is 1+1?")
run_conversation(messages)
```

For the time question, Claude uses the datetime tool. For the math question, it responds directly with no tool call. The loop adapts to each case from the stop reason alone.